The cost endpoint of the Usage and Cost Analytics API, which is in beta on Claude Platform, breaks down Claude Code cost per user when called with these query parameters:

```text
products[]=claude_code&group_by[]=actor
```

The `products[]` filter selects Claude Code, and grouping by `actor` yields the per-user split. To get cost by API key, group by `api_key_id` in place of `actor`. This beta API is separate from the legacy Usage and Cost API and its `/v1/organizations/cost_report` endpoint.